**Can I inline all the transcripts in my hillclimb results page?**

*I like having everything in one HTML file. For my Claude API eval hillclimb, why not embed every transcript and tool result in the custom results page?*

Size is the reason against it. Inlined content multiplies by cases x reps x rounds, where reps are the repeated attempts at each case, and the page balloons. Keep transcripts, tool results and large artifacts as links to their files. What does belong inline is the artifact that the grade depends on, and only that; test-split artifacts stay linked even then. A side-by-side transcript view is possible, but treat it as an extra to build when the user of the page asks for it.